Ingrid, a product manager, shared a brainstorming conversation with her team yesterday with no trouble. Today she can't share one in which Claude ran code and produced a spreadsheet.

The difference is the sandbox. Her company is on a Claude Enterprise plan with the new unified Claude experience (Chat and Cowork unified), where a chat continues in an isolated cloud sandbox once a task needs code or files. After a conversation has used its sandbox, sharing depends on two settings in Organization settings: Share chats and Share cloud sessions. Both must be on, and the more restrictive one applies.

If Share chats is on while Share cloud sessions is off, the spreadsheet conversation can't be shared, and the same is true the other way round. Ingrid needs an admin to turn on whichever of the two is off.